**How to keep a long data-migration agent talking (Python, Claude Sonnet 5.6)**

A migration agent may call tools many times in a row. Deep in such a sequence, Claude Sonnet 5.6 writes fewer progress updates, which are the short notes that precede a tool call as `thinking` blocks. Progress updates are in beta on Claude Platform.

**Step 1: return the text.** Send `display: "updates"` with the `thinking-display-updates-2026-08-18` beta. Every `thinking` block that has text is then an update.

**Step 2: ask in the system prompt.** This is one of two remedies for sparse updates. A line such as "Before moving to a new table, say briefly what you found and what you will do next" makes the request. Claude can still skip an update.

**Step 3: count the silence.** The other remedy is Anthropic's example "Reminding a quiet agent to send progress updates", which starts by counting tool-calling steps in which Claude wrote no update. This Python helper classifies one response, given its `content` blocks as dictionaries:

```python
INTERRUPTED = "This part of the response was interrupted before it finished."

def is_silent_step(content):
    called_tool = any(
        b["type"] in ("tool_use", "server_tool_use") for b in content
    )
    has_update = any(
        b["type"] == "thinking" and b["thinking"] and b["thinking"] != INTERRUPTED
        for b in content
    )
    return called_tool and not has_update
```

The helper skips the exact placeholder text that can end a response stopped by `max_tokens`, `model_context_window_exceeded` or `stop_sequence`. It relies on `"updates"`, because under `"summarized"` nothing separates updates from reasoning. On Claude Sonnet 5.6, shorter remarks stay `text`, and the helper doesn't count them as updates.

**Step 4: remind.** When the count calls for it, send a turn-scoped system message that asks Claude for an update.